**`agent_...`, `skill_...` and literal values in `ant apply` references**

`agent_...` and `skill_...` are Claude API resource IDs, and `ant apply` (`ant` CLI 1.30.0 or later) accepts them where a relative file path would otherwise go. Use an ID when the target is a resource that your project's files don't manage. Any other value, such as the object below, reaches the API exactly as you typed it:

```yaml
skills:
  - ../skills/pr-summary                 # managed here, by path
  - {type: anthropic, skill_id: xlsx}    # sent as written
```